**Claude Code: AWS timeout messages**

`AWS default-chain credential resolve timed out`, `Timed out after 60s waiting for AWS`, and `A request to AWS timed out. Check your network and proxy settings, then try again.` are three Claude Code messages about waiting too long on AWS. The Claude Code error reference places them with authentication errors. It does not place them with network errors, even though the third message tells the user to check network and proxy settings.